Founders gain room to concentrate on the work nobody else can do when they act as orchestrators and no longer as individual contributors. Anthropic holds that the founder's role is moving in this direction as AI changes how startups are built. It made the point in the May 14, 2026 article that presented "The founder's playbook: Building an AI-native startup."